Downloading batch results on Claude Platform on AWS does not have an IAM action of its own. The permission that lets a principal read batch metadata at `GET /v1/messages/batches/{id}` also opens `GET /v1/messages/batches/{id}/results`. It is granted by way of the `Get*` wildcards in the managed policies `AnthropicLimitedAccess`, `AnthropicInferenceAccess` and `AnthropicReadOnlyAccess`. The action behind both routes is `GetBatchInference`.